# Timeline: how the commercial-legal setup interview ends

The `cold-start-interview` skill belongs to the commercial-legal plugin in Anthropic's claude-for-legal repository. It interviews a contracts team and writes a practice profile, the file that records the team's playbook positions and escalation rules. These are the instructions it gives Claude for what follows.

**Before closing: the capabilities offer.** Claude asks "Want to see what I can help with?" and shows a tailored list if the user accepts. The skill's reasoning is that a new user knows neither where to begin nor what the plugin is capable of, and one offer answers both. If a concrete first task came up during the interview, the step is dropped.

**Step 1: summary.** Claude shows a summary of the profile, not the entire file, and asks what it got wrong.

**Step 2: research connector.** The user is asked to connect a research tool ahead of the first contract review. With none connected, every citation is flagged as unverified; with one, citations are verified against a current database. Cowork users go to Settings → Connectors, and Claude Code users authorize when a skill prompts them.

**Step 3: starter skills.** Proposals follow from the pain point the user named. The skill warns against promising what the plugin's other skills can't deliver, so Claude is to check which skills exist before offering them.

**Step 4: test run.** Claude invites the user to try a contract against the new playbook.

**Step 5: changeability.** The close explains that anything answered can be changed.

**Later sessions.** The interview is not meant to repeat: Claude checks the plugin config first and stops if it is populated. A related warning governs the interview itself, where vague answers such as "reasonable market terms" call for a gentle push toward a number, so that the playbook is not generic.